**Q: What's the `$` all over this Claude Code mod's code? And could an author obscure those calls so a review misses them?**

The `$` is the mods API. It's how a mod, a plugin that runs code inside Claude Code, reaches files, processes, and the network, through methods such as `$.fs.read`, `$.process.run`, and `$.http.fetch`.

As for hiding calls, Claude Code refuses to load a mod that uses the mods API in a way `claude plugin validate` can't read. That command lists the methods a mod calls on its `calls:` lines. This rule doesn't mean every failing mod is blocked: some validation failures don't stop loading, so don't approve a mod that fails the command.